**Appending `response.content` to Claude message history (Python)**

`response.content` is the complete list of blocks in a response returned by `client.messages.create()`. When Claude uses a tool, that list can include both a text block and a tool use block (the instruction naming a function and its parameters). A developer must add the whole list to the message history instead of extracting only the text. This Python pattern, taught in the Claude Academy course on Claude with Google Cloud's Vertex AI, keeps both blocks as context for future API calls:

```python
messages.append({
    "role": "assistant",
    "content": response.content
})
```